Exactly two callers escape the block on review-removal sessions in a Claude Platform customer's Enterprise Frontier Safeguards (EFS) S3 setup. Both are IAM roles in AWS account `804820989669`: `anthropic-review-broker-cases` and `anthropic-review-broker-aws`. Any other principal that calls `sts:AssumeRole` on the review role while declaring `anthropic-efs-review-removal` as its source identity, the label that names a session's job, meets an explicit Deny. The CloudFormation template puts that Deny in the review role's trust policy under the Sid `OnlyNamedRolesMayRemove`.